**A form, a host and an optional second host**

Filling in the request at https://claude.com/form/mcp-tunnels comes first, because access has to be requested while the feature remains in research preview on Claude Platform. Next comes one machine with Docker and Docker Compose, which holds the whole tunnel stack. If availability calls for more than a single machine, the same configuration is copied to additional hosts. That sequence describes the Docker Compose install of MCP tunnels.